During a pilot, a real estate listings company capped input tokens on its Claude workspace. The pilot is over, and a developer plans to undo the cap by copying the organization's number into the workspace.

The Rate Limits API, part of the Admin API, has a direct way to undo it. In the `limits` array sent by `POST` to `/v1/organizations/workspaces/{workspace_id}/rate_limits/{rate_limit_id}`, a `value` of `null` clears the override, the workspace-specific setting. The workspace then inherits the organization's value again:

```json
{
  "limits": [
    { "type": "input_tokens_per_minute", "value": null }
  ]
}
```

An integer of zero or greater does the opposite and sets an override for that limiter type, so `0` or a copied number doesn't clear anything. Clearing a type that has no override changes nothing. Setting workspace limits isn't available on Claude Platform on AWS.